# Troubleshooting: Tool Search Returns a Loosely Related Tool

**Applies to:** Python applications built on the Claude Cookbook recipe "Tool search with embeddings" (November 24, 2025), in which Claude calls a custom `tool_search` tool and your code ranks a tool library by semantic similarity.

**Symptom.** The results include a tool that has little to do with the request. In the recipe's own run, "stock market data" with `top_k=3` produced `get_stock_price` (0.524), `get_market_news` (0.469) and also `calculate_compound_interest` (0.244).

**Cause.** The search has no similarity cutoff. It returns the `top_k` highest-scoring tools however low their scores are, so weak matches fill the list once strong ones run out.

**Check the requested count.** The `input_schema` of `tool_search` has a required string `query` and an optional number `top_k`, which defaults to 5. In the run above, a count of 2 would have ended the list before the 0.244 match.

**Check the query.** It is meant to describe a kind of tool in natural language. The schema's examples are 'weather information', 'currency conversion' and 'stock prices'.

**Check the scoring lines if you changed them.**

```python
query_embedding = embedding_model.encode(query, convert_to_numpy=True)
similarities = np.dot(tool_embeddings, query_embedding)
```

Two conditions stand behind this code. The SentenceTransformer model that encodes the query, `all-MiniLM-L6-v2` in the recipe, is the one that produced `tool_embeddings` from the tool definitions, so both sets of vectors share a space. The dot product also equals cosine similarity because SentenceTransformer's embeddings are normalized. The recipe notes that larger embedding models can be tried for better accuracy.